Lena has inherited a billing service she has never read. She wants Claude to work out how to add a discount feature, and she has been typing "don't change anything yet" at the top of every request.

Claude Code's plan mode is the permission mode built for this. It tells Claude to research and propose changes before beginning the work: Claude reads files, explores by running shell commands, and writes up a plan. Edits made through Claude's file tools are usually blocked until she approves either the edit or the plan.

She starts it with `claude --permission-mode plan`.

Plan mode is not a guarantee that her files stay untouched. A shell command that runs while Claude is planning can still change them, and whether such a command prompts first depends on the session.